**Overheard at a desk: lessons, guides or samples?**

*Two engineers are planning a feature that will call the Claude API.*

**Inès:** I worked through some of the Courses at https://academy.claude.com/courses last month. Should I go back there now that we have a feature to ship?

**Kwame:** That depends on what you're missing. The Courses are Anthropic's lesson-style material, and they teach building with Claude one step at a time. If you want depth on taking a common use case to production, that's the job of the use case guides.

**Inès:** Where do those start?

**Kwame:** There's an overview at https://platform.claude.com/docs/en/about-claude/use-case-guides/overview.

**Inès:** I assumed those guides were the Claude Cookbook under another name.

**Kwame:** They're separate resources of different kinds. A use case guide is an in-depth production guide for building a common use case with Claude. The Cookbook is a collection of code samples and implementations that you can replicate.

**Inès:** So I have three choices: lessons in sequence, a thorough guide to a use case, or sample code to reproduce.

**Kwame:** Yes. For this feature I'd check whether a use case guide matches what we're building, then look in the Cookbook when we want code to replicate.

**Inès:** And when I run into a word I don't recognize?

**Kwame:** Try the Claude Platform Glossary, at https://platform.claude.com/docs/en/about-claude/glossary. It covers key terms and concepts for working with Claude, and for language models in general.